**Why an Admin API key cannot edit a federation issuer**

Holding an Admin API key is not enough to modify a federation issuer, the Claude API's record of an external OIDC identity provider trusted by an organization. That kind of key is refused for this operation. The credential that works is an OAuth access token scoped to `org:admin`, which comes either from a workload identity federation rule or from running `ant auth login --scope org:admin`. This requirement belongs to the Update Federation Issuer endpoint, reached with a POST to `/v1/organizations/federation_issuers/{federation_issuer_id}`.